The `transcript_read_server_busy` error has exactly one origin in the Compliance API:

```http
GET /v1/compliance/apps/sessions/local/{session_id}/messages
```

This endpoint returns the messages of a local session, one that ran on a user's machine. When the session is very large, a request for one of its pages might come back as a 429 with that code in `error.details.error_code`. The error might occur with either `order` value. No other `/v1/compliance/*` endpoint returns it, including those for remote sessions that run in the cloud.